A true-positive rate of nearly 100 percent was reached by one pentesting team after it gave its discovery agent more than source code. With tools for sending requests, checking responses and querying traffic logs, the agent no longer had to guess whether a path was reachable and tested candidates on the running application as it went. The case illustrates wider tooling advice: offer grep and glob for code search, SAST scanners or fuzzers, whatever the model says a task requires, and freedom to write new tools. Anthropic gives this advice in its May 2026 guide "Using LLMs to secure source code."